Credentials for customer-owned storage setup don't last long. Say you register a Google Cloud Storage bucket through Claude Platform's Admin API, pause to create it with Terraform, and come back to activate it. The short-lived `org:admin` access token that worked for the first call may need replacing by then. Enterprise Frontier Safeguards (beta) setup has one instruction for this case, whether you use cURL, the `ant` CLI or an Anthropic SDK: get a new token whenever a request returns a 401 error.